**Last month's sessions have async tools, today's request is refused**

*How can this be? Older Claude Managed Agents sessions of ours still run with async tools, while a fresh create call answers `is not available for this session`.*

Both can be true at once. That message, a 400 with the code `async_tools_unsupported`, means Anthropic doesn't offer async tools to the caller or for the session's configuration, or has stopped offering them. If Anthropic stops offering async tools for new sessions, existing sessions keep them. For the new session, either omit `async_tools` from the request or contact support. Managed Agents is a beta feature.